No email address, no password, and no way to log in to the Claude Console: one kind of identity in an Anthropic organization lacks all three, because it represents software and not a person. It has a name, it belongs to the organization as a whole, and two kinds of credential can act as it when calling the Claude API, namely a service account key and a federated token from Workload Identity Federation. This identity is the service account, and its ID has the form `svac_...`.